A team running a parcel-tracking service has a background worker that trades its cluster-issued identity token for Claude API access. Every attempt fails with the same two words, so a developer adds code to parse the error body for a cause.

That parser will find nothing. In Workload Identity Federation (WIF) on Claude Platform, `POST /v1/oauth/token` answers every denied assertion (the JWT from your identity provider) with a `401` `authentication_error` whose message is always `Authentication failed`. The response is deliberately opaque, because distinguishable errors would let a caller probe how a federation rule is configured.

The actual deny reason is recorded on the attempt's entry in the authentication history in the Claude Console, at https://platform.claude.com/keys/workload-identity?tab=history. An entry might show `match_subject_prefix`, for example, meaning that the JWT's `sub` claim failed the rule's `subject_prefix`.